A Claude Academy card is the interactive display in which the Claude Academy connector shows an item from Anthropic's free learning site, in apps that support it. When an exercise runs in the card, what the user types into it isn't saved. The card doesn't send that input to the connector, and it doesn't send it to Claude.